**Aurora: A Connector Between Claude and Consilio Data**

Aurora is a connector listed in the Claude marketplace under the line "Search your Consilio matters, docs, and more." A connector, in this sense, is an add-on that gives Claude access to data held in another system. In Aurora's case that system is Consilio, and the data includes a user's engagement data, document data and other data. The connector is read-only, so Claude can look up Consilio records through it but cannot use it to change them.

Three levels of Consilio data shape how Aurora is used. The matter is the outermost of the three, and a user can ask Claude to locate one either by the client or by the matter's alpha-code. Workspaces sit inside a matter, and Claude can be asked to list them. Documents are the third level, and a user can request a full-text search across them, which looks through the text of the documents for the requested terms.

Access through Aurora has a limit in addition to being read-only. The marketplace listing states that "Every response is scoped to what you're already entitled to see on the Consilio web products." By that account, the connector follows the entitlements that a person already holds on Consilio's web products and does not widen them. The two limits address different things: the read-only design concerns what can be done with the data, while the scoping rule concerns which data appears in a response.